# Troubleshooting: Claude refuses an auto-connect sign-in for a tunneled MCP server

**Applies to:** Enterprise Managed Auth (auto-connect) on Claude Team and Enterprise plans, for a connector whose MCP server sits behind an MCP tunnel. Auto-connect signs an organization's users in by exchanging a signed identity assertion for an access token, with no consent screen.

**Symptom:** Claude refuses the sign-in.

**First check: the two hostnames.** Look at `issuer` and `token_endpoint` in the authorization server metadata. Each must be on the connector's tunnel domain. Take a connector at `https://docs.abc123.tunnel.anthropic.com/mcp`, whose tunnel domain is `abc123.tunnel.anthropic.com`:

| `issuer` host | `token_endpoint` host | Result |
| - | - | - |
| `docs.abc123.tunnel.anthropic.com` | `docs.abc123.tunnel.anthropic.com` | Users are signed in |
| `auth.abc123.tunnel.anthropic.com` | `auth.abc123.tunnel.anthropic.com` | Users are signed in |
| `auth.xyz789.tunnel.anthropic.com` | `auth.xyz789.tunnel.anthropic.com` | Refused |
| `auth.abc123.tunnel.anthropic.com` | `auth.example.com` | Refused |
| `auth.example.com` or `auth.example.corp` | Any host | Refused |

A different tunnel doesn't count, and neither does moving only one of the two fields onto the right tunnel.

**"I already filled in Tunnel OAuth configuration."** Auto-connect doesn't read the values under **Tunnel OAuth configuration**. The fix is to route the authorization server through the tunnel and publish split metadata that carries the tunnel URLs, in lowercase and without a port.

**Related symptom: an unexpected `resource` value.** If Claude sends `https://docs.abc123.tunnel.anthropic.com` when you expected an internal name, your Protected Resource Metadata probably lists an internal hostname. In that case Claude substitutes the origin of the connector's tunnel URL. Publish the connector's tunnel URL as `resource`.